**Q: I've written initiation reports before and they took weeks. I assume the earnings-analysis skill treats an earnings update as the same sort of multi-week, whole-company job?**

It doesn't. The earnings-analysis skill, part of the earnings-reviewer agent plugin in Anthropic's financial-services repository, gives an earnings update a turnaround of 1-2 days. Its scope is the quarterly results, and its focus is what's new. The multi-week, whole-company description matches what the skill says about an initiation report, which takes 3-6 weeks, has the complete company as its scope and focuses on everything. For a request for an initiation report, the skill says to use a different skill.